**Questions and answers: permissions and agents in Claude Code 2.1.118 and 2.1.119**

**Does an agent's tool list apply when Claude Code runs with `--print`?**
From 2.1.119 it does. `--print` mode honors the `tools:` and `disallowedTools:` entries in the agent's frontmatter, which matches how interactive mode behaves.

**What happens to `permissionMode` when an agent is selected on the command line?**
Version 2.1.119 made `--agent <name>` honor the `permissionMode` given in the agent definition for built-in agents.

**Can PowerShell commands be approved automatically?**
Yes. As of 2.1.119, PowerShell tool commands can be auto-approved in permission mode, just as Bash commands can.

**Will custom auto mode rules replace the built-in list?**
They can be added alongside it. Since 2.1.118, including the string `"$defaults"` adds your rules to the built-in list instead of replacing that list. The settings that accept it are these:

- `autoMode.allow`
- `autoMode.soft_deny`
- `autoMode.environment`

**Does waiting at a permission prompt inflate the timing that hooks see?**
It does not. The `duration_ms` value, added in 2.1.119 to the inputs of `PostToolUse` and `PostToolUseFailure` hooks, measures tool execution time. It excludes permission prompts, and it excludes PreToolUse hooks as well.